A bug in the code that assembles an authorization request won't be reported through the redirect when an app uses the beta for signing in with Claude. If a parameter of a standard authorization request is omitted or has an invalid value, the flow doesn't return to the app, and the developer needs to fix the request. The symptom to recognize is an error page shown without a redirect.